Tomás manages the Slack setup at a mid-sized publisher and has been made a Claude Tag admin. He has already given Claude extra access in several editorial channels one at a time. Now he wants to cover a whole family of similarly named channels in one step, and he wonders whether his role allows it.

Claude Tag splits this work by role. Deciding where a bundle (a set of access for Claude) applies is open to two kinds of people: an Owner in the Claude organization or a Claude Tag admin. Attaching a bundle to channels by name is restricted further and requires an Owner.

Tomás can keep adding the bundle to **Slack**, to a workspace, or to individual channels himself. For the name-based group, he has to ask an Owner of the Claude organization to do the attaching.